A Linux administrator looks after Fedora workstations, RHEL servers, a Debian build machine and some Alpine hosts. He installs all software through each system's own package tool and dislikes piping a downloaded script into a shell. When a team requests Claude Code, he asks whether it can follow his usual routine.

It can. Besides the native install, Homebrew and WinGet, Claude Code can be installed with the apt, dnf or apk package managers on Debian, Fedora, RHEL and Alpine. He uses the package manager that belongs to each distribution and skips the `curl` install script. The version minimums still matter when he picks machines: Claude Code supports Debian 10 or later and Alpine Linux 3.19 or later. After installing, a user opens a terminal in a project and runs `claude` to begin.